**Q: We want Claude in Slack to use a sensitive connection, but only a handful of people should be working with it. Where should it go?**

Add it at the private channel level. Claude Tag (beta, Team and Enterprise plans) sets credentials and repository access at three levels: organization-wide, workspace, and private channel. Workspace access applies to every public channel in the Slack workspace, and organization-wide access applies everywhere Claude Tag is installed, so both are too broad for your case.

A private channel holds extra credentials or repositories on top of what the workspace grants, which keeps them to a smaller group. A channel set up for legal work, for example, keeps its tools and memory separate from an engineering channel. A Primary Owner or Owner has to do this setup.